`client.files.upload()` in the Anthropic TypeScript SDK (`@anthropic-ai/sdk`) takes its content through the `file` parameter, which accepts four forms: a `File`, a `Response` from the built-in `fetch`, an `fs.ReadStream`, or whatever the `toFile` helper returns. Other request parameters that correspond to file uploads accept the same forms. The helper is a named export that sits beside the default `Anthropic` export.

```typescript
import Anthropic, { toFile } from "@anthropic-ai/sdk";

const client = new Anthropic();

await client.files.upload({
  file: new File(["quarterly notes"], "notes.txt", { type: "text/plain" })
});

await client.files.upload({
  file: await toFile(Buffer.from("draft text"), "draft", { type: "text/plain" })
});
```